**Q: Two odd hangs in the assistant-ui Managed Agents quickstart: text that doesn't stream, and a chart that never shows up. Where should I look?**

If you send a message and nothing streams but no error appears, the streaming gate is likely off. Token previews (`event_deltas`) roll out per organization, and without them replies still arrive, just whole. If nothing ever arrives, open DevTools, go to Network, and find the `stream` request. It should be a pending `text/event-stream`.

A chart that never renders while the session sits idle likely means the result for `show_chart`, the agent's custom tool, never went out because the tab was closed. Re-open the chat. The controller answers pending custom tools when it attaches.